The Analyze phase of Claude Academy's portfolio performance review workflow includes portfolio-level analysis of the data that Claude retrieved earlier from FactSet. The example prompt opens: "Calculate the weighted average portfolio return based on position sizes for each time period. Compare each holding's total return against the NASDAQ-100 index returns." Claude thus produces a return figure weighted by position size for every period and measures each holding against a benchmark index.